Only one kind of Claude organization starts out findable by people who sign up with a work email address: a new Team plan organization, where the option comes pre-selected in plan onboarding. A new Enterprise plan organization starts with the option disabled on the Organization and access page, and existing Team or Enterprise organizations begin with it off too, although an admin of an existing organization can turn it on in settings whenever they like. The option is discoverability, part of organization discovery, which organizations using single sign-on (SSO) can't use.